**Q: Once we clear our slowest stage, are we finished, or should I warn leadership that something else will crop up?**

Warn them. Anthropic's article "The path to an AI-native SDLC" says that after you fix one bottleneck in the software development lifecycle, a new one often appears. It cites Anthropic's Deputy CISO, who wrote that in his experience test and CI (continuous integration) is the most painful bottleneck for engineering teams making this change. The article doesn't regard the earlier work as wasted: its approach is to clear one bottleneck, find the next, and count each as a step toward an AI-native SDLC.